A public library's catalog team runs two jobs on the Claude API: tagging a large backlog of book records and answering tricky research questions from patrons. Their Ruby code sends both jobs to the model that appeared in the first example they copied:

```ruby
message = client.messages.create(
  model: Anthropic::Model::CLAUDE_OPUS_5_6,
  max_tokens: 1000,
  messages: [{ role: "user", content: "Suggest subject tags for this book record." }]
)
```

With a budget meeting ahead, they need to know whether that choice suits each job. The Claude Platform Models overview answers this kind of question by comparing Claude models on two dimensions, capability and cost. The team can read it once with the research questions in mind, where capability weighs most for them, and again for the tagging backlog, where cost matters more. Each request names its model in the `model` argument, so the two jobs can be configured separately.